A recipe publisher wrote house style rules into its agent's system prompt. When the agent split a big editing job among workers of its own design, the developer assumed every worker had those rules and was puzzled by a worker name she never chose.

In Claude Managed Agents (beta), such a job is a workflow run, and a worker defined by the workflow program is an inline agent. It uses the model of the session agent, the agent the session runs. Its system prompt, however, is the one the workflow wrote, not the session agent's.

The inline agent's name and description also come from the workflow. If the workflow supplied no name, the server assigns one. She should therefore not count on the session agent's prompt being present in those threads, while the model does match.